`stop_reason: requires_action` means a Claude Managed Agents (beta) session is waiting on the client, and while it waits it takes only settle events. Sending a `user.message` to steer the running outcome (a goal that a grader scores against a rubric) returns a 400, and so does chaining another `user.define_outcome`. Async tools relax one half of this rule: in a session that uses them, the steering message is usually accepted at `requires_action`, though not always. The exception covers steering only, not a chained outcome.